The default AWS credential provider chain is one of two sources of AWS credentials for the Anthropic Terraform provider on Claude Platform on AWS (`platform = "aws"`). The other is a profile named in the `aws_profile` argument. Whichever source applies, the provider uses those credentials to sign its requests. It checks them against `aws_account_id` and stops if they belong to any other account. Matching the account isn't sufficient: the credentials also need the permissions that the IAM policies for Claude Platform on AWS define.